**The Windows client secret helper script for Box in Claude Desktop**

On Windows, the Box client secret helper script is a `.cmd` file that outputs the Box OAuth client secret for Claude Desktop on third-party inference. An example path is `C:\Program Files\Corp\box-mcp-secret.cmd`, with this content:

```bat
@echo off
echo {"clientSecret":"YOUR_BOX_CLIENT_SECRET"}
```

A secret typed into the file is visible to anyone who can read that file. If devices have a secret store or vault CLI, the script should read the secret from it instead.